**True or false? Four claims about the advisor tool**

Test each statement against how the Claude API advisor tool, a server-side tool in beta, behaves. The executor is the model doing the task, and the advisor is the model it consults.

**"The advisor goes in the request's top-level `model`."**
False. That position belongs to the executor. The advisor is set by the `model` field within the advisor tool definition.

**"`max_tokens` on the tool definition limits only the advisor's visible text."**
False. This optional field bounds the advisor's total output for each call, and thinking counts along with text. When the cap is hit, the result block reports `stop_reason: "max_tokens"`, and the advice shown to the executor ends with an appended truncation note.

**"A one-hour cache lifetime for the advisor's prompt has to be requested explicitly."**
True. The optional `caching` field looks like a cache breakpoint, and its `ttl` defaults to `"5m"`. The only other value is `"1h"`. With no `caching` field at all, the advisor's prompt goes uncached.

```json
{
  "type": "advisor_20260301",
  "name": "advisor",
  "model": "claude-opus-5-5",
  "max_tokens": 4000,
  "caching": {"type": "ephemeral", "ttl": "1h"}
}
```

**"Every organization can name `claude-opus-5-6` as its advisor."**
False. Claude Opus 5.6 requires data retention. If an organization doesn't meet that requirement, selecting it, or any other advisor that requires retention, returns `400 invalid_request_error`. The replacement in that situation is `claude-opus-5-5`, the advisor used in the definition above.